Resuming an agent cleanly after a pause depends on something having kept its conversation history, the state of its sandbox and its outputs. Storing these server-side is the deliberate approach of Claude Managed Agents (beta), whose long-running sessions are stateful resources. That choice has two data handling consequences. The product currently falls outside HIPAA Business Associate Agreement (BAA) coverage. It also currently falls outside Zero Data Retention, unless it is self-hosted Claude Managed Agents, the arrangement in which you run the whole service on your own infrastructure and hold the data yourself.